**Comparison: job board filters and conversational search with Dice in Claude**

The Dice listing in the Claude Marketplace (claude.com/marketplace/plugins/dice) offers a way to look for active tech jobs from inside Claude, drawing on Dice's own database. It sets this method against traditional job board filters, the preset controls that a job site offers for narrowing results, and it describes those filters as a source of complexity that users can skip.

| Aspect | Traditional job board | Dice in Claude |
|---|---|---|
| Expressing a need | Setting filters | Asking conversationally, in natural language |
| Narrowing the search | Changing filter settings | Refining criteria through chat |
| Where the narrowing happens | On the job board | Within Claude |

After asking and refining, the Dice user navigates to real job opportunities. The listing also claims a gain in speed and ease, saying that natural language lets people "search faster and more easily than ever". That comparison is the listing's own claim.

The breadth of the database gives a job seeker a good deal to narrow down. According to the listing, Dice has specialized only in tech for more than 30 years, its jobs span every tech discipline from AI/ML to cybersecurity, and the employers are companies of all sizes. A person who wants an AI/ML role, for example, starts from that whole range, names the discipline in a first message, and adds further criteria as the chat continues.